Every quarter, a parks department coordinator opens admin screens and types into a spreadsheet which crews may use a trail-report plugin. A Python developer offers to generate the sheet.

The Plugins API for Claude Enterprise supplies the rows through `GET /v1/organizations/plugins/{plugin_id}/installation_settings`, using an Enterprise Admin API key with `read:plugins`. For an organization-owned plugin it lists each group's setting and the plugin's own organization-wide setting, ordered by `created_at` descending. The organization-wide entry is absent while the plugin inherits its marketplace's default. A `target_type` filter of `organization` or `rbac_group` narrows the list to one kind.

```python
client = anthropic.Anthropic()

plugin_id = "plugin_01Hq3vX8kZcN2mB7pR4tY9wL"

for setting in client.organization.plugins.installation_settings.list(plugin_id):
    print(f"{setting.plugin_id}: {setting.installation_preference}")
```

The loop fetches more pages as needed, so no paging code is required.